Seeing "limit reached, resets at *time*" in Claude Code means the included usage pool has run out, and the time shown is when the usage window resets. Until then, a lighter model can be selected with the `/model` command. Temporarily using an API key, which is pay-as-you-go, is another route, provided the organization permits it. This message and these options apply to people signed in with a Claude Enterprise seat.